**Changing Claude Code's behavior at launch**

To adjust how Claude Code works when you start it, for instance by picking an agent or turning on screen-reader friendly output, you pass flags to the `claude` command on the command line:

```bash
claude --agent my-custom-agent
claude --ax-screen-reader
```

Someone checking whether a particular option exists should not treat the built-in help as the full inventory. Some available flags never appear in what `claude --help` prints, so absence from that list doesn't prove that a flag is unsupported.